Tomasz teaches an evening coding class and wants to show students how extensions for Claude Code are usually laid out. He needs a handful of starting shapes that range from tiny to complete.

Three common patterns appear in the plugin-structure skill, which ships in the plugin-dev plugin of Anthropic's claude-plugins-official repository. A minimal plugin holds a single command with no dependencies. A full-featured plugin carries every component type: commands, agents, skills, hooks, MCP server definitions in `.mcp.json`, and shared scripts. A skill-focused plugin provides only skills, each in its own folder with a `SKILL.md` file.

What the three share is the manifest, the file of plugin metadata and configuration, at `.claude-plugin/plugin.json`. Tomasz can tell his class that this file stays in place in every pattern, and that directories for components are created only when the plugin actually uses them.